A research computing engineer supports a protein design team that has outgrown its single GPU workstation and would like to use the shared cluster. Anthropic's Binder Gauntlet guide covers this as Route B: Claude Code runs the binder design workflow while the GPU steps are submitted as batch jobs on the cluster.

The guide sets conditions. The team should complete Route A, the version on one GPU machine they control, once before trying Route B. Claude Code then has to run where the scheduler's command is available: either where `kubectl` runs with a context for the cluster, for Kubernetes, or on a login node where `sbatch` runs, for Slurm. The image or environment described in `cluster/README.md` must also be in place before the run starts.